**I see a stack called `anthropic-storage-` plus a long suffix in our AWS account. Is that the one to delete when we're finished with Claude's safeguards bucket, and can we undo it?**

Confirm the name against your deploy command. For a customer-owned S3 bucket set up with CloudFormation for Enterprise Frontier Safeguards (EFS, in beta), the stack is named `anthropic-storage-<RoleDigest>`, or `anthropic-storage-<organization ID>` when the setup uses fixed role names. Deleting it removes Anthropic's access and keeps both the bucket and its key.

You can't undo it just by redeploying: deploying the template again doesn't restore Anthropic's access. Contact your Anthropic account team before selecting that bucket for a workspace again. Delete the stack only as the final step, after the bucket's External Storage is gone.